"Confirm Required Credentials" is step 2 of the Meeting SDK Windows runbook in the Zoom plugin, a partner-built Claude plugin. It lists three items. The first is the Meeting SDK app credentials, meaning the Client ID and Secret. The second is a Meeting SDK signature/JWT generated by the backend. The third is the meeting identifiers, `meetingNumber` and password, together with a ZAK, the credential for host start flows, when one is needed.